Messages, emails and tasks gathered for an activity summary contain people's names and references to projects that need decoding. Where the user keeps a memory system, namely CLAUDE.md, Claude is told to draw on it to work out who and what those names refer to. This direction, which depends on the user having that memory system, is one of the notes in the digest skill of the Enterprise Search plugin from Anthropic's anthropics/knowledge-work-plugins repository.